**Q: Moved our customer support chat to Claude Haiku 5.5 for speed. Which effort level gets the quickest replies?**

Use `low`. Claude Haiku 5.5 is fastest at `low` effort, and that level suits chat and short tool tasks, which is the kind of work a customer support conversation involves.

For context, Claude Haiku 5.5 is the model to try when a support agent's replies remain too slow after lowering effort, because of retrieval-augmented generation (RAG), tool use or long prompts. The general starting point for support is Claude Opus 5.6, which balances cost, accuracy and response time. Since speed was your reason for switching, pair Claude Haiku 5.5 with `low` effort.